A backend developer at a shipping company has a change ready to commit and one nagging question: has this part of the system caused outages before? Her team records its incidents in PagerDuty, but she doesn't want to read through old incidents by hand before every commit.

PagerDuty Pre-Commit Risk Score addresses this question. It is a plugin made by PagerDuty and listed in the claude.com plugin marketplace. The plugin scores pre-commit diffs, meaning the code changes that have not yet been committed, against PagerDuty incident history. The aim is to surface deployment risk before the code ships.

The plugin requires a PagerDuty API key, so she needs one before using it. She then runs the plugin's command on her current changes:

```
/risk-score
```